**Q: We do a lot of text message marketing through Brevo. Does the Claude plugin handle that too, and with which tools?**

SMS campaigns are covered by three tools in the Brevo plugin for Claude: `sms_campaigns_get_sms_campaigns`, `sms_campaigns_get_sms_campaign` and `sms_campaigns_create_sms_campaign`. Two are "get" tools, one plural and one singular, and the third is a "create" tool. According to the plugin's listing in the Claude marketplace, Claude can draft SMS campaigns, and the drafts are saved directly to your Brevo account for you to review before sending. These three are part of the 21 tools that the listing shows in total.